**If one session writes a file to disk, will the next session on the same Claude Managed Agents environment find it in its sandbox? I pictured the environment as a long-lived machine.**

That picture is mistaken. In Claude Managed Agents (beta), an environment is a sandbox configuration, not a running machine. You create it once and reuse it, but every session receives its own isolated sandbox, a fresh Linux container. Two sessions that share an environment therefore share its configuration and not a container. What you reuse is the ID, passed as a string in `environment_id` each time a session starts. In the Python SDK, with `agent` and `environment` already created:

```python
session = client.beta.sessions.create(
    agent=agent.id,
    environment_id=environment.id,
)
```